During review of a construction estimating app, a teammate flags one line: the code saves each agent-written quote to disk using whatever name the file reports. The author only wanted a local copy of every output.

With Claude Managed Agents in Python, fetching an output takes two calls. `client.beta.files.download(f.id)` returns the content, and `file_content.write_to_file(out_path)` saves it. The reviewer is right about the name: `f.filename` is untrusted and must not be used as a path. Build the path from `f.id`, and keep the filename for display.

```python
import os

out_dir = os.path.join("session_files", session.id)
os.makedirs(out_dir, exist_ok=True)

files = client.beta.files.list(
    scope_id=session.id,
    betas=["managed-agents-2026-04-01"],
)
for f in files.data:
    if not f.downloadable:
        continue
    file_content = client.beta.files.download(f.id)
    out_path = os.path.join(out_dir, f.id)
    file_content.write_to_file(out_path)
    print(f"Saved {f.filename} to {out_path}")
```

The `downloadable` check skips files that were mounted into the session.